**Q: How do I decide whether an MCP tunnel is the right tool for my setup? I'd like a quick test I can apply to each of our servers.**

Check each Model Context Protocol (MCP) server against two situations. MCP tunnels, which give Claude a path to a server inside your private network, fit when:

- Claude needs to use an MCP server that can't have a public endpoint.
- You can't allow inbound traffic from Anthropic's IP addresses.

A server that is already reachable from the internet falls outside both cases, and you should connect Claude to it directly. For the servers that do need a tunnel, the feature is available in Claude Enterprise and is in research preview on Claude Platform.